Two teams at a game studio share a quest editor in which Claude writes long dialogue scripts into a tool call. One team uses Claude Models on Google Cloud (Anthropic managed), and the other uses Claude Models on Google Cloud (Google managed). Writers on both teams want script text to show up sooner.

Both variants support fine-grained tool streaming, through the Messages API and for all models, so neither team has to move. The feature passes tool input along as Claude generates it and skips server-side buffering and JSON validation.

On a streaming request, the script tool gets `eager_input_streaming` set to `true`. The editor starts an empty string at `content_block_start` for a `tool_use` block, appends the `partial_json` of each `input_json_delta`, and parses at `content_block_stop`. That parse can fail on partial JSON and needs error handling.